**Q: Turning on agent identity for self-hosted Claude Managed Agents. Which side do I configure first, the agent or the MCP gateway?**

Start with the receiver, meaning the MCP server or gateway that the agent calls. Agent identity has your Managed Agents server sign a short-lived JSON Web Token naming the agent and send it with that agent's MCP calls, and the receiver checks it against public keys that you publish. If the agent begins sending tokens while the receiver isn't yet set up to accept them, the agent's calls can fail. So have the gateway accept that agent's tokens first, and only afterward change the agent's MCP server entry so that tokens start going out.